A team of 360 people produced 150 ideas and more than 60 submissions at a single AI hackathon in March 2023. To make room for it, the company put its normal business operations on pause and involved the whole organization. That company was Zapier, and it called the strategy "Code Red," as Anthropic's case study on Zapier's use of Claude Enterprise records.